The Code with Claude session "Do agents dream of data models" (the title comes from its page address) is about Hex's dreaming infrastructure, described as transforming end-user agent interactions into governed data context. Its description calls the session "Extremely practical for building dreaming systems, including missteps." By that account, the content is aimed at constructing such systems, and missteps are part of what it covers.